**Q: Do I have to pass the key into the Foundry client by hand, or will it pick one up from my environment? If so, what should the variable be called?**

It picks one up. In the TypeScript package `@anthropic-ai/foundry-sdk`, which accesses the Claude API via Microsoft Azure AI Foundry, the `apiKey` option of the `AnthropicFoundry` constructor defaults to `process.env.ANTHROPIC_FOUNDRY_API_KEY`. Name your environment variable `ANTHROPIC_FOUNDRY_API_KEY` and the client uses it as the default. Passing it explicitly gives the same value:

```ts
import { AnthropicFoundry } from '@anthropic-ai/foundry-sdk';

const client = new AnthropicFoundry({
  apiKey: process.env.ANTHROPIC_FOUNDRY_API_KEY, // the default
  resource: 'example-resource',
});
```

Note the word `FOUNDRY` in the middle of the variable's name.